**`build_report.py` at the end of `modernize-brief`**

The `build_report.py` script refreshes the report in the code-modernization plugin. After the Modernization Brief (the phased plan) is written, the `modernize-brief` command tells Claude to run it, with `$system` standing for the command's system argument:

```
python3 "${CLAUDE_PLUGIN_ROOT}/scripts/build_report.py" $system
```

The command describes this step as a convenience. If the script fails, or if `python3` is missing, Claude is told to say so in one line and carry on.